# Social rows and email rows in canva-creator, compared

Every row in a campaign calendar built by the canva-creator skill, part of Anthropic's small-business plugin, follows one of two paths.

| | Canva (social) | Text-only |
|---|---|---|
| Channels | Instagram, Facebook, X/Twitter, LinkedIn | Email (newsletter, marketing, drip) |
| Output | Canva design, caption, scheduled HubSpot post | Subject, preheader, body |
| Delivery | Staged in HubSpot | Surfaced inline for the owner to send |
| Use of Canva | Yes | Never |

The ban on Canva for email is total: no templates, autofill, design copies, asset uploads or exports. The skill gives two reasons. Email-template autofill produces placeholder graphics when a template has more image slots than there are photos, and variation thumbnails fail to render in chat previews. When an owner requests a Canva email design, the skill sends Claude to `reference/gotchas.md` for the redirect language.

The routing is recorded in Stage 1, when Claude builds the posting calendar from the brief's themes, channels, cadence and hard dates such as launches, sales and holidays. A `Path` column holds the assignment, and each email row is tagged `Text-only` before the calendar is presented. In the skill's sample, a Jun 2 Instagram feed post is `Canva (social)` and a Jun 5 email on the same linen launch is `Text-only`. The calendar is limited to 30 days unless the brief says otherwise, and Claude flags scheduling conflicts early, for instance two posts on one day for the same product.

At Checkpoint 1, Claude revises the calendar until the owner approves it and then states the split aloud: "N rows go through Canva, M rows go through text-only drafting". A wrongly categorized row costs nothing to fix at that point, which is no longer true once designs exist.